In Linked billing, a beta feature of Claude Platform OAuth, the callback parameters `state` and `iss` let your back end trust the redirect that `auth.claude.com` sends to your redirect URI after a customer approves your app. `state` must equal the value you stored when the approval began, which shows that the same browser came back. `iss` must be `https://identity.anthropic.com/users`, which shows that Claude sent the callback. A missing or mismatched value in either one means your back end stops.

```python
if not secrets.compare_digest(params.get("state", "").encode(), state.encode()):
    raise ValueError("state does not match")
if params.get("iss") != "https://identity.anthropic.com/users":
    raise ValueError("iss does not match")
```

This Python sample needs `import secrets`.